**Long answers cut short while a program is busy**

A developer built a tool that requests lengthy report drafts from Claude through Claude for Government. The tool reads part of the response, pauses to write to a slow database, then resumes. Some drafts end partway through, always after one of the longer pauses.

The pauses are the likely cause. Claude for Government release 2026.11.04.1 changed the API to end a long response when the client stops reading it for 30 seconds. The client here is the developer's tool, and a database write that holds up reading for that long lets the API close the response.

The fix is to keep reading without gaps of 30 seconds. The tool can collect the response as it arrives and do the slow database work separately or after the response is complete.